Before raising money, a startup founder needs two things: a rough count of how many businesses could buy her logistics software, and the names of the people at those businesses who make buying decisions.

The Crustdata plugin for Claude handles both as prospecting tasks. It builds lead lists of companies and decision-makers that fit an ideal customer profile, meaning a description of the kind of customer a business most wants. Its marketplace listing says there are 150+ filters for this, among them job title, seniority, industry, location, headcount, funding and technologies. She could narrow companies by industry and headcount, then narrow people by title and seniority. For the market estimate, Crustdata can count the matches, which gives her a number to size her market.